An HTTP 400 from `GET /v1/models/{model_id}`, the Get a Model endpoint of the Claude Models API, may carry a specific code in its body. Reading `error.details.error_code` shows it. Since the two codes listed for this endpoint share the same status, that field is what tells them apart: one is `organization_on_hold`, the other `claude_code_key_creator_not_member`. Get a Model, like every method, can return the general HTTP errors as well.